**Q: I removed a few chats from Claude, and the monthly recap that summarized them disappeared. Can I be certain it's out of my data export too?**

Normally it's out, but you can't be certain right away. When you delete a chat, session, or task that a monthly recap used, the Claude app hides that recap, and a recap hidden for this reason isn't included in your data export. The exception is that, in some cases, a recap of a deleted chat, session, or task stays stored for longer. During that time it may appear in your export, until it's removed. The monthly recap is the usage summary on the Reflect page for Free, Pro, Max, and Ultra plans.